**Finding the reason behind a plan**

Kenji maintains a booking site for a climbing gym. He asked Claude for a plan on Friday, and on Monday he opens it wondering what the feature was called and why he wanted it in the first place.

Because he used the html-plan community plugin, the top of the page tells him. An html-plan page is a tree of claims, and its first entry is the Title. The Title answers the question "What is this?" and appears as a short name. Under the heading "Why", the page shows the user's own words, so what Kenji reads there is his wording.

With the name and the reason in view, he can open the three levels below the Title, which cover what someone can now do or see, how that works, and where in the code it is.